A mid-conversation system message is a `role: "system"` message placed within the conversation, on the platforms that support it. With Claude Fable 5.2, which returns a 400 error for forced `tool_choice`, it is the way to require a specific tool call on the current turn. Append it after the latest `user` turn. In it, name the tool, state that the call is required for this turn, and tell Claude to open its response with the call. Earlier turns aren't touched, so their prompt cache hits and thinking blocks stay valid.